**Q: I've been a litigator for years, and our material is messy, nothing like neat templates. What does Anthropic claim Claude can do for disputes work?**

Anthropic's guide "Claude for the legal industry" describes litigation practices as processing huge volumes of unstructured material on tight timelines. Its claim is that Claude can shorten review cycles and improve consistency in that setting. The use cases it lists are discovery document review and privilege coding, deposition preparation and witness summaries, brief drafting and citation checking, pleadings analysis and motion drafting, and expert report review. The guide presents these litigation and disputes examples as illustrative rather than exhaustive.